**Q: New to the Claude API. When I answer a `view` request from the text editor tool, do I make up my own ID for the reply?**

No, you copy one. The reply is a `tool_result` block, sent inside a `user` message, and its `tool_use_id` repeats the `id` from Claude's `tool_use` block, the block that asked for the file. Alongside it go `"type": "tool_result"` and a `content` string with the file's text. If the request had the `id` `toolu_01A09q90qw90lq917835lq9`, the block in Python is:

```python
{
    "type": "tool_result",
    "tool_use_id": "toolu_01A09q90qw90lq917835lq9",
    "content": '1: def is_prime(n):\n2:     """Check if a number is prime."""\n3:     if n <= 1:\n4:         return False',
}
```

The sample shows only the opening lines of `primes.py`, each with its line number prepended. Note that the field is called `id` in the request and `tool_use_id` in your answer.